Sharing one identity token between Anthropic and a second service creates a risk in Workload Identity Federation. If an Idira Secure Workload Access (SWA) JWT-SVID, the JWT that carries a workload's SPIFFE ID, names both audiences, the second service could present it to Anthropic. To avoid this, a JWT-SVID meant for the Claude API is requested with a single audience: `https://api.anthropic.com`.